**Two IDs and a return address**

A customer can't tie a new encryption key to their account with a platform until they know the platform's organization ID and their own user profile ID, and they also need to know where the finished key's details should go. The platform supplies all three by editing the instructions first: it fills in every `<ORGANIZATION_UUID>`, fills in every `<USER_PROFILE_ID>`, and writes in the place to send the details. The file being edited is `customer-key-setup.md`, which belongs to the optional customer key step of Enterprise Frontier Safeguards (EFS) on Claude Platform.